**Matt Gorman, Chief AI Officer, Travelers**

Matt Gorman is Chief AI Officer at Travelers. In Anthropic's case study "Deepening risk expertise through AI," Gorman said: "Our partnership with Anthropic is important to how we execute on AI at scale. We pair their leading assistants and models with Travelers' proprietary data and expertise to help drive our agenda across the enterprise."